**Worked Example: A Small Crew's Shared Sheet in payroll-prep**

Suppose the owner of a small crew has no payroll system connected and uploads a shared sheet. The payroll-prep skill in Anthropic's Small Business plugin treats spreadsheet upload as its fallback path, a common one for crews that rely on paper, shared sheets or a photo of a whiteboard. Its instructions would apply as follows.

Before touching the data, Claude is to confirm the inclusive start and end dates, the pay date when money lands, the frequency (weekly, biweekly, semimonthly or monthly) and whether the run covers hourly crew, salaried staff or both.

The owner does not need to reformat anything, since any reasonable layout is accepted and mapped. Claude looks for name or ID, date, time in and time out, break minutes or an already-deducted flag, totaled hours if present, a job, class or cost code if tracked, and a pay type of regular, PTO (paid time off), holiday or unpaid.

Next comes the break question: does the sheet already net out lunch? Treating a netted sheet as if it were not netted shortchanges each worker by half an hour daily, and the skill ranks this as the most common upload error.

Imagine the sheet has both punches and a totals column. The hours are still recomputed from the punches. Had it shown totals alone, Claude would use them and tell the owner, because the anomaly checks that depend on punch times would not run.

Finally, suppose one worker from the last run has no rows and an unfamiliar name appears. The absence is flagged as either an unrecorded termination or a missing timesheet. The newcomer is flagged if no hire record exists and is not paid while off the roster.